`client.beta.sessions.update` in the Anthropic Python SDK resets a session's idle time on a self-hosted Claude Managed Agents server when an administrator passes it the session ID alone. The result includes an `updated_at` value. This loop applies it to one agent's idle sessions:

```python
client = Anthropic()

for session in client.beta.sessions.list(
    agent_id="agent_local_011CYm1BLqPXpQRk5khsSXrs", statuses=["idle"]
):
    print(session.id, client.beta.sessions.update(session.id).updated_at)
```

If the agent is paused, run the loop once its status is `paused`, just before unpausing it.